**Called `parse::<Order>()`, now where's my `Order`?**

*I expected to read the reply text and deserialize it myself afterwards. Anthropic Rust SDK.*

That step is already done. The typed value lives in the reply's `parsed_output` field, and you unwrap it with `?`:

```rust
#[derive(serde::Deserialize, schemars::JsonSchema)]
struct Order {
    product: String,
    /// Unit price in dollars
    price: f64,
}

let reply = client.messages().parse::<Order>(params).await?;
let Order { product, price } = reply.parsed_output?;
println!("{product}: ${price}");
```

`parsed_output` is a field, so it has no parentheses. Destructuring gives you `product` as a `String` and `price` as an `f64`. `Order` derives both `serde::Deserialize` and `schemars::JsonSchema`, and `parse()` requires the SDK's `schemars` Cargo feature. The Rust SDK is still in beta.